`consumer_routing_profile` and `agent_routing_profile` are the two resource names in the Zoom Contact Center Routing Profiles scopes, according to the granular OAuth scopes reference in the partner-built Zoom plugin for Claude. Each has read, write, update and delete variants ending in `:admin`, such as `contact_center:update:consumer_routing_profile:admin`. Getting one profile and listing profiles use the same read scope: `contact_center:read:agent_routing_profile:admin` covers both Get an agent routing profile and List agent routing profiles.